Strict tool use in the Claude API (`strict: true` on a tool definition) names four places in a tool's `input_schema` where protected health information (PHI) must not appear: property names, `enum` values, `const` values, and `pattern` regular expressions. All four are part of the schema definition, which is compiled and cached without the same PHI protections as messages. In this Python tool definition, the property name `passengers` and its `enum` list are two such places:

```python
{
    "name": "search_flights",
    "strict": True,
    "input_schema": {
        "type": "object",
        "properties": {
            "destination": {"type": "string"},
            "passengers": {
                "type": "integer",
                "enum": [1, 2, 3, 4, 5, 6, 7, 8, 9, 10],
            },
        },
        "required": ["destination"],
        "additionalProperties": False,
    },
}
```